During her first week carrying the pager, a junior developer hears that "builds are acting up." She needs to decide whether the trouble lies with the machines that run the builds.

The example runner-infra triage reference in Anthropic's oncall-kit, a fictional worked example about CI runners (the machines that execute jobs), lists four symptoms of this failure class:

- Jobs are queued but not starting, and queue age is climbing.
- Jobs start and then die mid-run from OOM (out of memory), disk or network problems.
- One runner class is unhealthy while others are fine.
- The cloud provider returns capacity errors because an instance type is unavailable.

If what she sees matches one of these, the reference's first checks are the next step. Her team's real list would be drafted by `oncall-setup` from its own incident history.